# Briefing: Checks, Sandboxing and Developer Aids in computer-use-best-practices

**Subject.** `computer-use-best-practices` is a teaching project in the `anthropics/claude-quickstarts` GitHub repository that demonstrates Claude computer use locally on macOS, without Docker. Its README states that there are no safeguards against the agent uploading sensitive screenshots, deleting or overwriting data, or operating any application, and it strongly discourages running the agent outside a virtual machine.

**Permission check.** A preflight module, `computer_use/preflight.py`, verifies two macOS permissions: Screen Recording and Accessibility.

**Shell, file and app tools.** Three files in `computer_use/tools/` cover this ground. Bash and python run sandboxed through `shell.py`, which caps their output; the profile for `sandbox-exec` is `sandbox/default.sb`. File editing goes through `editor.py`, whose four operations (view, create, str_replace and insert) work in the scratch directory. Applications are launched by `open_app.py`, which calls `open -a ...`.

**Developer interfaces.** The `dev_ui/` directory holds three:

- `trajectory_viewer/`, a transcript viewer written with Streamlit.
- `tool_panel/`, a FastAPI page for testing tools, offering per-tool forms and click-to-coordinate.
- `localization_demo/`, which demonstrates label localization through the resize/rescale round-trip.

Their shared design tokens are kept in `assets/anthropic.css` within `dev_ui/`.

**Automated tests.** The project uses pytest, invoked as a Python module:

```bash
python -m pytest
```